A construction punch-list app recovers from agent failures by starting a fresh session and forgetting the old one. Its developer wants the right sequence for one case: a tool option is refused after work has already begun.

In Claude Managed Agents (beta, header `managed-agents-2026-04-01`), the Messages API can refuse async tools for a thread's model or for the organization while the session runs. This appears on the session's stream as `model_request_failed_error`, a type that other failed model requests share. Recovery has two steps:

1. Interrupt the agent, which ends its open scripts.
2. Create a new session without async tools. If the model is the cause, a new session with a supported model works instead.

For a session without async tools, omit `async_tools` or send:

```json
"async_tools": {"type": "disabled"}
```

The app's shortcut skipped the first step.